**When data and systems sit inside the corporate network**

An issue tracker, an internal wiki, or a private database behind a firewall points toward a locally run MCP server instead of a remote connector, which is hosted on the developer's servers and accessed through Anthropic's infrastructure. The same holds for zero-trust compliance within corporate network boundaries, and for privacy-sensitive operations meant to stay on the user's machine. For each of these needs, the option to pick is a Claude Desktop extension packaged as an MCP Bundle (MCPB).